A federation rule (`fdrl_...`) is the Workload Identity Federation resource that binds a federation issuer, a registered OIDC provider, to an Anthropic service account. Its match conditions say what an incoming JWT must satisfy. Its target names the service account that a matching JWT maps to. Its authorization settings give the OAuth scope and the lifetime of the Claude API token minted when the rule matches.